Money is tight for a man launching a coffee subscription, and he is tempted to render his testimonial-style clips at a lower resolution to spend less. The clips are UGC, meaning videos in the style of user-generated content, with a person's face filling much of the frame. The QuickDesign skill, shipped in the quickdesign plugin in the anthropics/claude-plugins-community repository, describes three resolutions for Seedance 2.0 Reference-to-Video (`seedance-2.0-r2v`): `480p`, `720p` and `1080p`. It sets `1080p` as the default for all UGC. The skill grants that `720p` is meaningfully cheaper, but it warns that `720p` comes out soft on faces. He can see the price of the default setting with the QuickDesign CLI, for example for a 12-second clip:

```bash
quickdesign cost seedance-2.0-r2v -d 12 -r 1080p
```